Timeouts, size limits and switched-off features in Claude Desktop's Code sessions can be governed from the Enterprise Admin Console in third-party (3P) deployments, since v20.24353.0 of 2027-01-05, although only a few such variables reach sessions in WSL or over SSH. The update also put previously saved values into effect, which is why a review beforehand was advised. The variables are found in the console's Claude Code settings, under `env`.